The `auth.static_bearer` block belongs to the `anthropic_beta_vault_credential` resource in the Anthropic Terraform provider, a resource that represents a credential stored in a vault. Three arguments make up the block, and the schema marks all of them optional: `mcp_server_url`, `token_wo` and `token_wo_version`.

```terraform
auth = {
  static_bearer = {
    token_wo         = "bearer_exampletoken"
    token_wo_version = 1
    mcp_server_url   = "https://example-server.modelcontextprotocol.io/sse"
  }
}
```